**I put `.beta` in front of all my Claude Enterprise admin calls in Python for consistency. Is that right for both groups and invites?**

Only for groups. In the Anthropic Python SDK, the Claude Enterprise group methods hang off `client.beta.organization.rbac_groups`, while invite methods are reached without the beta namespace, at `client.organization.invites`. The invite methods are `create`, `list`, `retrieve` and `delete`. Here are the two paths side by side:

```python
client = anthropic.Anthropic()

for group in client.beta.organization.rbac_groups.list(limit=20):
    print(group.id, group.name, group.source_type)

for invite in client.organization.invites.list(limit=20):
    print(invite.id, invite.email, invite.status)
```

To run this snippet, the Enterprise Admin API key needs `read:rbac_groups` for the first loop and `read:members` for the second.